Knowledge bases are the right fit for reference material an agent needs only some of the time, according to Anthropic's article "Building agents: When to fold subagents into your main agent loop." Facts such as policies, metric definitions, and product specs can sit behind a search or lookup tool that the model calls, or they can ship as reference files inside a skill. Anthropic advises against having code retrieve this context and paste it into prompts.